**HTTP 401 for a user who signs in through the app**

Tomás, an accountant, returns from two weeks away and finds that Claude Desktop reports an expired session. His firm connects Claude Desktop on 3P to Claude Models on Google Cloud (Anthropic managed), the Anthropic-operated Claude API billed through Google Cloud, using in-app Google sign-in. With that method, on version 19.28495.1 or later, users click **Sign in with Google Cloud** and authenticate in a browser.

For HTTP 401 or an expired session with this method, the first check is whether the user has signed in again. Tomás does so.

If the error continues after a fresh sign-in, the next question goes to the firm's Google administrator: does a Context-Aware Access rule block the OAuth client that the sign-in uses? These two steps apply to in-app Google sign-in; the other authentication methods have different checks for a 401.